Settings > Connectors is where a user connects a new tool for Claude, and it is available on the Claude mobile, desktop and web apps. Connected tools, such as Gmail or Slack, became reachable from Claude's voice mode with the update of July 23, 2026. Anthropic states that Claude will ask for permission before it uses one of those tools.